**Q: To keep my Claude Messages API requests small, I only add the wait tool once an async call is actually in flight. My prompt cache stops hitting at exactly that request. Coincidence?**

No, the two are directly connected. The wait tool, which Claude calls to wait while async tool calls are running, is an entry in `tools`. Adding it partway through a conversation changes `tools`, and that change invalidates the prompt cache.

Declare the wait tool on the first request of the conversation and leave the entry alone afterward. There is a second reason to do this if you rely on preserved thinking: adding or editing the wait tool entry is also one of the edits that can fail the prefix check.